**Does the sign-up dialog switch on by itself once we ship?**

*Marketing wants to announce that people can choose Continue with Claude when adding our connector from the Connectors Directory. The code deploys Friday. Will Claude detect support automatically?*

It won't. The dialog box that offers **Continue with Claude** stays off for a connector listing until you test it with your listing and ask Anthropic to turn it on. Deploying the code, or passing the check on your test server with a custom connector, doesn't enable it.

Schedule the listing test and the request to Anthropic ahead of the announcement. Signing in with Claude is also a beta service and might not be suitable for production use.